**Q: Halfway through a job I update `ANTHROPIC_WORKSPACE_ID` to point at staging. Does the federated Claude API token I got earlier follow along?**

It stays where it was minted. Workload Identity Federation (WIF) exchanges your identity provider's JWT for a short-lived Anthropic access token, and the workspace scope is fixed during that exchange. The token belongs to the workspace that `ANTHROPIC_WORKSPACE_ID` named at that moment, and editing the variable afterward does not alter a token you already hold.

To act in staging, run a new exchange with staging's `wrkspc_...` ID. One caveat applies to the `ant` CLI: without a profile it does not pass this variable into the exchange, so there the workspace goes in a federation profile's `workspace_id`, with `ANTHROPIC_PROFILE` set to that profile's name.